# Schema change proposal: warehouse tables for Claude usage and cost rows

This proposal adapts a Claude Console organization's tables from the legacy Usage and Cost API to the beta Usage and Cost Analytics API (`/v1/organizations/analytics/usage` and `/v1/organizations/analytics/cost`).

**Loader.** Stop unnesting `results` from oldest-first time buckets. Each element of `data` is now one row, ranked by `order_by`, with its own `starting_at` and `ending_at`, a `group` object of dimensions and a `usage` or `cost` object of metrics. Combinations without activity produce no row. `limit` sets rows per page (default 20, range 1 to 1,000).

**Drop `description`.** Neither the string nor `group_by[]=description` exists. Structured columns replace it: `model`, `cost_type`, `token_type`, `context_window`, `service_tier`, `inference_geo` and `speed`. One cost request can group by all seven.

**Allow nulls.**
- `inference_geo` is `null` for usage with no geo, where the old report said `"not_available"`. The filter `inference_geos[]=not_available` still selects those rows.
- `service_tier` is `null` for usage with no tier, where the old report said `"standard"`.
- `model` is `null` on code execution rows, which are new to the usage data.

**Remove a special case.** The default workspace arrives with its real `workspace_id`, so the rule mapping `null` to "default" goes away. Claude Enterprise organizations differ: they receive `null` in that field.

**Widen constraints.** Cost rows carry the actual `service_tier`, no longer limited to `standard` or `batch`. `amount` has six decimal places (`"123.450000"` in place of `"123.45"`) and is expressed in cents.

**Add columns.** `list_amount` (cost at list prices) on cost rows, `total_tokens` on usage rows, and `requests` on both.